**Can `endpoint_url` be `http://10.0.0.5:4318` for a Claude API telemetry destination?**

No, that URL breaks three rules. When you register an OpenTelemetry destination with `POST /v1/organizations/telemetry_destinations`, `endpoint_url` is the base URL of your collector's OTLP/HTTP endpoint, and it must meet all of these conditions:

- The scheme is `https`, so `http` is out.
- The host is a hostname, not an IP address such as `10.0.0.5`.
- The port, if you give one, is 443, so `4318` isn't accepted.
- The URL has no query string, no fragment, and no username and password.
- The length is at most 2,048 characters.

A valid value is `https://gateway.example.com`. Since credentials can't go in the URL, put your collector's authentication header in the destination's `headers` map.